# Who can change it? A decision guide for model requests in Claude for Government

Requests about models in Claude Desktop on Claude for Government go to different people, and some cannot be granted inside the organization at all. Match the request to one of these cases.

**"I want a different model to answer me."** The user handles this. The model picker in Claude Desktop shows which Claude model is answering and lets the user switch to another one.

**"The model I want isn't offered to my seat tier."** This goes to an administrator. A seat tier is assigned to each member by the organization, and its **Allowed models** determine which models the member sees. Administrators can change a tier's allowed models.

**"An error says I need a newer version," or "Someone on my tier has a model that I don't."** This is an app update. Some models need a newer version of Claude Desktop, so the user updates the app or asks an IT administrator to do it.

**"Please turn on the 1M context window for this model."** No one can do that from the admin portal. The context window is how much of a conversation Claude keeps in view at once, and 1M means about one million tokens, where a token is roughly a word or part of one. Anthropic sets, model by model, whether the 1M window is offered.

**"I'd like to use fast mode."** Claude Code's fast mode isn't available in Claude for Government.